# Self-test: true or false on Google Cloud IAM for Claude

These statements concern Claude Models on Google Cloud (Anthropic managed) and its predefined roles: `roles/claude.viewer`, `roles/claude.user` and `roles/claude.admin`.

**1. An Admin can delete an agent.**
False. Agents can be archived but not deleted. Admin and User hold `agents.create`, `agents.update` and `agents.archive`, the last of which authorizes `POST /v1/agents/{agent_id}/archive`. Viewer has none of the three.

**2. Deleting an environment requires the Admin role.**
False. `environments.delete` is in both User and Admin, as are `environments.create`, `environments.update` and `environments.archive`. Viewer can list and read environments through `environments.list` and `environments.get`, and cannot change them.

**3. A self-hosted sandbox worker can run a session with `environments.processWork` alone.**
False. Other permissions are required as well. Examples are `skills.get` for downloading the agent's skills, `sessions.get` for reading the session and its events, and `sessions.update` for sending tool results.

**4. `roles/claude.user` is enough for such a worker.**
True. It includes every permission the worker needs, and so does `roles/claude.admin`.

**5. A Viewer can see which credentials a vault contains.**
True. `vaults.get` authorizes `GET /v1/vaults/{vault_id}/credentials` and the read of a single credential.

**6. An Admin can retrieve a credential's secret by reading it.**
False. The service never returns secret fields of a credential.

**7. A Viewer can check a stored MCP OAuth credential.**
False. `POST /v1/vaults/{vault_id}/credentials/{credential_id}/mcp_oauth_validate` requires `vaults.verify`, which only User and Admin hold.